**use-case-triage and PIA generation**

The `use-case-triage` skill in the `privacy-legal` plugin of anthropics/claude-for-legal sits upstream of PIA generation and is faster than it. A PIA is a privacy impact assessment. Triage does not write that assessment; it determines whether one is needed and on what terms. The deep work belongs to the plugin's separate PIA generation skill, and when triage finds that an assessment is required, it offers to continue into PIA generation.